The `/code-review` command is the local review command in Claude Code. In Claude Code v2.1.333 or later, it follows the `REVIEW.md` at the repository root. That is the same file of review-only instructions that tailors Code Review, the Claude Code feature that reviews pull requests, to a repository.